Competitive landscape decks, comparable company analyses, stock screening, PowerPoint file creation, sector reports and packaged research notes are each handled by a separate component of one Claude marketplace plugin. In that order, the six components are competitive-analysis, comps-analysis, idea-generation, pptx-author, sector-overview and market-researcher. The plugin that includes all six is called Market Researcher.